# Known Limitations of the Zoom Meeting SDK for Web, by Browser

The Zoom plugin for Claude, kept at `partner-built/zoom-plugin` in the GitHub repository anthropics/knowledge-work-plugins, includes a browser-support reference for the Zoom Meeting SDK for Web. That reference sorts the SDK's known limitations into four groups: every browser, Safari, Firefox, and mobile.

Two limits hold no matter which browser a participant uses. End-to-end encryption (E2EE) is not supported on any web browser. A web participant also cannot be remote-controlled, because browsers don't support this.

Safari carries three further gaps. It has no virtual background support, and it cannot share the audio of a browser tab. Sending a screen share is limited to Safari 17+ on macOS Sonoma. The plugin's screen sharing recommendations narrow that last point: the version requirement applies to Client View, one of the SDK's two views, while the other, Component View, works on earlier Safari versions.

Firefox also has three. WebRTC video is absent because Firefox uses a different implementation. Tab audio sharing is missing, as it is in Safari. The Stay Awake feature, which uses the browser's WakeLock API, is unavailable too.

The longest list belongs to mobile browsers on iOS and Android. There, participants cannot send a screen share, cannot use virtual backgrounds and cannot edit a whiteboard. Stay Awake and remote control are unavailable as well.

Some gaps overlap across groups. Virtual backgrounds are missing in both Safari and mobile browsers, tab audio sharing in both Safari and Firefox, and Stay Awake in both Firefox and mobile browsers.